Someone who wants to reach their Webex meetings, their Webex messages and their Vidcast video content while working in Claude can look for one entry in the Claude marketplace. That entry says the access is secure and happens directly inside Claude. It is titled Webex for Claude, and the integration it offers is called the Webex Suite MCP.